**Q: We launched Linked billing without Offline access and now want refresh tokens. Do we unlink everyone and relink them?**

Don't unlink anyone. Turn on **Offline access** on the app's **Permissions** tab, then have each linked customer approve again, through the same approval as their first link and with their existing user profile. Ask for `billing:attribution offline_access` this time, and replace the stored connection ID with the new one the code exchange returns. Until a customer approves again, you have no refresh token for them, which is the token that renews access without asking. To avoid this extra round, turn the setting on before customers link. Linked billing is in beta on the Claude API.